Fast and broad adoption of Claude at Bain & Company, where more than 7,000 employees were actively using it within weeks, was cited by an Anthropic executive as a signal of what is possible when the right technology is paired with the expertise to deploy it effectively. The remark came from Steve Corfield, Anthropic's global head of business development and partnerships, in the announcement of the two firms' partnership on August 25, 2026.